**Getting Claude to follow your intended workflow**

An MCP connector gives Claude access to a product's tools, but on its own it leaves Claude inferring the workflow from what those tools are called. A developer who wants a set order of steps, specific defaults, and a clear picture of good output, regardless of each user's phrasing, needs a place to record them. In a Claude plugin, that place is skills.